**Q: So each LLM-judged rule in the Claude Cookbook content moderation pipeline means the engine fires off another Claude request while evaluating? That sounds slow.**

The engine makes no such request. In "Content policy enforcement with Claude", an LLM-judged derived field is a yes/no question that the compiler adds for a clause needing judgment, such as `depicted_person_apparent_under_25`. It gets answered during the same single extraction call that fills every other field for that piece of content. By the time the rule engine runs, the judgment is an ordinary value of true, false or null. Calling a model from inside the engine would break its determinism, and this design keeps it a pure function. A null judgment still routes the content to review.